**Questions about the credential for EFS customer-owned storage**

These answers cover Admin API requests that set up customer-owned storage on Google Cloud Storage. The feature is part of Enterprise Frontier Safeguards (EFS, in beta) and places a workspace's Sealed Safety Data in a bucket that sits in your own cloud account.

*Which credential do the requests need?*
An access token with the `org:admin` scope, on every setup request. A second condition applies to the person behind it: the token's account must have the admin role.

*My shell already exports `ANTHROPIC_API_KEY`. Can I add the token next to it?*
No. If the `ant` CLI finds both `ANTHROPIC_API_KEY` and `ANTHROPIC_AUTH_TOKEN`, the API key is what goes out, and your token is not used. Put the token in `ANTHROPIC_AUTH_TOKEN` and clear the other variable:

```bash
export ANTHROPIC_AUTH_TOKEN="<your org:admin access token>"
unset ANTHROPIC_API_KEY
```

*Do the SDKs pick differently from the CLI?*
They make the same choice. The Python, TypeScript, C#, Go, Java, PHP, Ruby and Rust SDKs all send the API key when the two variables are present together, so run the same two commands before you start a program in any of those languages.

*Can I save the token and keep using it?*
Only for a limited time, because the token is short-lived. Plan to obtain a new one during the work.

*What should I do with a 401 error?*
Get a new access token and set `ANTHROPIC_AUTH_TOKEN` to it. That response is the same for cURL, the `ant` CLI and each SDK. The replacement needs the `org:admin` scope as well, from an account with the admin role.